Five minutes is the default lifetime of a cache entry in a Claude agent session, and the developer does not have to switch caching on to get it. To see how much was written to the cache and how much was read back, look at the usage that the session reports. This always-on form of prompt caching, which reuses stored prompt prefixes, belongs to Managed Agents. Its status there is Beta for all models, on the Claude API, Claude Platform on AWS, and Claude Models on Google Cloud (Anthropic managed).